SMS-based codes fall short of the Foundation bar in Anthropic's Zero Trust for AI Agents guide, which wants phishing-resistant 2FA, meaning FIDO2 or passkeys, as the default whenever human authentication is in the loop. A related goal is keeping an attacker from carrying credential material off a compromised host. For production systems and sensitive internal tools, in service-to-service and human-to-service calls alike, the guide meets that goal by tying credentials to attested hardware, which it calls hardware-bound credentials.